**We skipped product management entirely while building our MVP. Everything ran through me. What processes should exist now, and how would Claude help?**

Anthropic's Founder's Playbook says the Launch stage requires lightweight, repeatable processes that need no founder intervention to trigger or function. It advises using Claude for the design work in four areas. The first is how your product timeline and work cycles are structured. The second is what a spec, the written description of a feature, has to include before Claude Code touches that feature. The third is how bug reports get triaged and routed. The fourth is what your weekly metrics report covers and how it is distributed.